Neither `allow_package_managers` nor `allow_mcp_servers` extends the reach of web search or web fetch in Claude Managed Agents (beta). Both are networking settings of a `limited` environment. The first opens package manager hosts to sandbox code, and the second opens no host to that code. Enabling either one adds no hosts for the `web_search` and `web_fetch` tools.